**Q: Did someone at JetBrains really claim that Claude hit a perfect score on valid code?**

Yes, under specific conditions. Vladislav Tankov, AI Director at JetBrains, said in Anthropic's customer case study: "Claude consistently outperformed other models in our coding applications." He continued: "When we implemented it for in-editor code generation, we achieved 100% syntactically correct code on multiple datasets—something we hadn't seen with any previous model." The 100% figure concerns syntactic correctness, applies to in-editor code generation, and was observed on multiple datasets. It is JetBrains' own report about its use of Claude in Amazon Bedrock, and the Claude version is not named.